**Q: I've been prompting Claude for a while and always describe the output I want. Is there any reason to also spell out how it should get there?**

Yes, for certain tasks. Describing the result is one way to be specific, and giving process steps is the other. Process steps are specific steps that you write into the prompt for Claude to follow. They are particularly useful when you want Claude to think through a problem systematically, or to consider multiple perspectives before it arrives at a final answer.

Take a story prompt: instead of having Claude jump straight to writing, you can ask it to brainstorm options, choose one, and outline a key scene first. Keep your output descriptions too, since the two approaches are often used together.